The `Authorization` header carries a customer's OAuth access token when you call Claude over raw HTTP in Claude Platform Linked billing (beta). The token is sent as a bearer token, taking the place of your operator service account's credential:

```http
Authorization: Bearer <customer access token>
```

Leave out the `x-api-key` header. For `/v1/messages` and `/v1/chat/completions`, the token is enough to bill the customer, so neither `billing_policy` nor the `anthropic-user-profile-id` header has to be added.